**Q: Are calendar cutoffs OK inside Agent Skill instructions? Seems like a neat way to future-proof them.**

They do the opposite: time-sensitive instructions will become wrong, so leave them out. This is the kind of wording to avoid:

```markdown
If you're doing this before August 2025, use the old API.
After August 2025, use the new API.
```

Write the method that applies now as a plain statement under a heading such as "Current method," with no date condition attached. Anything about the previous approach that is still worth recording goes into a separate "Old patterns" section. That section gives Claude the historical context while keeping it out of the main instructions, so the primary content stays uncluttered and names a single way to do the job.